Matching on error text is how a birdwatching journal app running `claude-haiku-5-5` sorts out failures around its chat summaries, and the developer wants something sturdier.

On-demand compaction on the Claude API (beta, header `compact-2026-09-04`) returns a signed summary block, and several of its failures put a code in `error.details.error_code`:

- `compaction_unavailable` (529 `overloaded_error`): a transient server problem while producing a block or reading one sent back. Retry.
- `compaction_block_misplaced` (400): summarized messages remain in front of the block. Remove them.
- `compaction_signature_invalid` or `compaction_content_mismatch` (400): the `signature` or `content` was changed. Send the block exactly as returned.
- `compaction_nothing_to_summarize` (400): send at least one `user` or `assistant` message.

The handler still needs a fallback, since only some 400 errors carry such a code. Parameter errors, such as a field that can't be combined with `compaction`, have a message only.